On Claude Models on Google Cloud (Google managed), `anthropic-user-profile-id` is the header that holds a user profile's ID, which attributes the request to an end customer. The ID belongs in this header and not in the request body. With an SDK, use the latest version of the client for this platform and pass the ID in its user profile argument. The client then sends the header.